**Got `"resultType": "input_required"` from an MCP server and collected the answer. Do I resend with the same id?**

No. In Model Context Protocol (MCP) version 2026-07-28, the retry's JSON-RPC `id` MUST differ from the initial request's. Send `tools/call` again with the tool's `name` and `arguments`, add `inputResponses`, and include `requestState` if the server provided one. Here the first call used `id` 2 and the server asked for `github_login`:

```json
{
  "jsonrpc": "2.0",
  "id": 3,
  "method": "tools/call",
  "params": {
    "name": "get_weather",
    "arguments": {
      "location": "New York"
    },
    "inputResponses": {
      "github_login": {
        "action": "accept",
        "content": {
          "name": "octocat"
        }
      }
    },
    "requestState": "eyJsb2NhdGlvbiI6Ik5ldyBZb3JrIn0..."
  }
}
```

The required `_meta` fields are omitted above for brevity, but the retry MUST include them as every request does.